An incoming oncall engineer is given one priority before anything else in a handoff report: a single line naming the most important item, what to do next about it, and a link to its thread. A list is not allowed there, and all other items wait for later sections. Above that line sits a header with the rotation, the window's start, end and timezone, and the outgoing and incoming names, flagged "partial, as of HH:MM TZ" only when the window is still running. This is the "Start here" opening of the `oncall-handoff` template in Anthropic's claude-tag-oncall plugin.